After a weekend spent building an add-on for Claude Code, a hobbyist programmer wants it listed for others. His habit from open source is to fork the repository that holds the list and propose an edit.

That route fails for anthropics/claude-plugins-community. Pull requests opened directly against that repo are closed automatically, because all changes flow from Anthropic's internal review pipeline. The repository is a read-only mirror, and its `.claude-plugin/marketplace.json` list is synced nightly from that pipeline. The README tells authors to submit community plugins via clau.de/plugin-directory-submission, so he should send his plugin there. The repository itself is also deprecated and will be archived and then deleted.